**How should a repo-driven sync of Claude Tag Slack settings work?**

*We want Claude's per-channel config in version control, applied by a script. What's the algorithm?*

Use three steps with the Claude Tag API (beta, Claude Enterprise only):

1. Key the configuration by Slack's own IDs, find each channel by them, and set up any that's missing.
2. Compare each returned channel's stored values with your configuration.
3. Send the settings that differ, and clear the ones your configuration doesn't declare by setting them to `null`.

The lookup in Python:

```python
client = anthropic.Anthropic()

page = client.beta.organization.claude_tag.slack_channels.list(
    slack_workspace_id="T01ABCD2EFG",
    slack_channel_id="C05HJKL6MNP",
)
```

Step 3 has two exceptions. Omit the reply mode (how Claude takes part in a channel) unless you declare one. If the environment is refused with `runner_pool_restricted`, resend the other settings and tell an organization owner.